**Q: In Claude Desktop, `sonnet` means Sonnet 4.5 on every cloud provider, correct? We use both Vertex AI and Bedrock.**

That stopped being true with Claude Desktop v18.19841.1 (2026-12-01). In third-party (3P) deployments, the release changed `sonnet` to mean Sonnet 5.5 instead of Sonnet 4.5 with Vertex AI and Foundry. With Bedrock, `sonnet` still meant Sonnet 4.5. After that update, the same name could point to different models on your two providers.

There is one exception on Vertex AI and Foundry: the change doesn't apply when an `inferenceModels` entry has `anthropicFamilyTier` set to `sonnet`. If you have such an entry, it should name a current Sonnet that your account serves.